**Q: Got contextual retrieval working in the notebook. Any starting point for running it on AWS or Google Cloud?**

For AWS, there is ready-made starter code. The Claude Cookbook guide "Enhancing RAG with contextual retrieval" (September 13, 2024) points AWS users to the Lambda function in `contextual-rag-lambda-function`. For GCP, the guide suggests spinning up your own Cloud Run instance and following a similar pattern, so the setup there is yours to build. Contextual retrieval is the guide's approach of adding chunk-specific context to each piece of a document before embedding it, so that a retrieval augmented generation (RAG) application finds the right chunks more accurately.